**Q: I tried reading `message.status` on a `RateLimitEvent` in the Python Agent SDK and that's not where the status lives. What fields does the event have?**

The status is nested one level down. `RateLimitEvent`, which the Python Agent SDK (`claude-agent-sdk`) emits when rate limit status changes, has only three fields:

```python
@dataclass
class RateLimitEvent:
    rate_limit_info: RateLimitInfo
    uuid: str
    session_id: str
```

`rate_limit_info` is a `RateLimitInfo` object holding the current rate limit state, so the status is at `message.rate_limit_info.status`. The other two fields are identifiers: `uuid` is the unique identifier of this event, and `session_id` is the session identifier.